A Skill has one of four origins. It may be resolved from an installed plugin (`"plugin"`), be a sample that Anthropic published (`"anthropic_example"`), be a shared, read-only Skill published by Anthropic (`"anthropic"`), or be written by the platform user and private to their workspace (`"custom"`). In the Anthropic Terraform provider, the `anthropic_beta_skill` data source reports the origin in the `type` string nested inside its read-only `source` attribute.

```terraform
data "anthropic_beta_skill" "lookup" {
  find_one_by = {
    source = "custom"
  }
}

output "source_type" {
  value = data.anthropic_beta_skill.lookup.source.type
}
```